**Q: Rule has `paths` but seems to apply to everything. Claude Code. Why?**

Check whether the YAML frontmatter parses. When the YAML between the `---` markers at the top of a rule file can't be parsed, Claude Code ignores the frontmatter and loads the rule as though it had no `paths` field. The rule isn't dropped; it loses its file scoping. In your project's `.claude/rules/` directory, a rule without `paths` is loaded at launch, which would match what you're seeing.

To view the parse error, start Claude Code in debug mode:

```bash
claude --debug
```

Fix the YAML that the error points to so Claude Code can read the `paths` patterns.